The `MessageListResponse` object of the Claude Compliance API, which holds a single message in a chat conversation, takes a reduced form when the chat's `deleted_at` is set. In that case `content` is an empty list, while `files`, `generated_files` and `artifacts` are each null. The condition depends on the `deleted_at` value of the chat that the message belongs to.